# Code review: a second-page request for RBAC Groups

A teammate in a Claude Enterprise organization submitted a shell command meant to fetch the second page of groups from List RBAC Groups, a beta organization endpoint of the Claude API that only Claude Enterprise organizations can use:

```bash
curl "https://api.anthropic.com/v1/organizations/rbac_groups?page=2" \
    -H 'anthropic-version: 2026-10-21' \
    -H "Authorization: Bearer $ANTHROPIC_API_KEY"
```

**Comment 1: `page` takes a token.** The command treats `page` as a page number. On this endpoint `page` is an optional string whose value comes from the `next_page` field of the previous response. Store that token, for instance in `NEXT_PAGE`, and send it back:

```bash
curl -G https://api.anthropic.com/v1/organizations/rbac_groups \
    --data-urlencode "page=$NEXT_PAGE" \
    -H 'anthropic-version: 2026-10-21' \
    -H "Authorization: Bearer $ANTHROPIC_API_KEY"
```

**Comment 2: nothing decides whether the request is needed.** The command runs unconditionally. Each response includes `has_more`, a boolean reporting whether additional results lie in the requested page direction, so the script should read it first. The two pagination fields have separate jobs: `has_more` says whether more data exists, and `next_page` supplies the token for retrieving it. Anthropic's example response shows why the distinction matters, since it pairs `"has_more": false` with a non-null `next_page` string.

**Comment 3: handle every field of the response.** The body has `data`, `has_more` and `next_page` at its top level. Collect groups from `data`, which is an array of `BetaRBACGroup` objects, and allow for `next_page` being null so that the script never sends the text "null" as a token.